Chess coaching software submits each game review through a tool, and the call is mandatory. Its developer picked a Claude model that allows mandatory calls, then added `thinking: {type: "enabled"}` in the hope of deeper analysis. The Claude API answered with an error.

Two settings collide here. Forced tool use, set with `tool_choice` type `tool` or `any`, works with adaptive thinking on models that accept it, but it returns an error with manual extended thinking, which is what `thinking: {type: "enabled"}` turns on.

Removing that setting or using adaptive thinking clears the conflict, though a forced response skips thinking and has no `thinking` block. To let Claude think before the call, use `auto`. Adaptive thinking does not help on Claude Fable 5.2 or 5.1, Claude Mythos 5.2 or 5.1, Claude Opus 5.6 or 5.5, or Claude Sonnet 5.6 or 5.5, which reject forcing regardless.